The 400 that reads "Compliance API is not enabled for this organization" is not limited to the time before setup. It comes back on every Compliance API endpoint if an administrator later turns the API off. One kind of organization is treated differently: for a linked Claude Console organization with Enterprise Frontier Safeguards, certain endpoints keep working while its parent organization's Compliance API is off.